The sampling parameters `temperature`, `top_p` and `top_k` could not be tuned on Claude Sonnet 5 (`claude-sonnet-5`), which launched on June 30, 2026. Setting any of them to a non-default value made the Claude API return a 400 error. This was one of three behavior changes that applied when migrating to the model. The other two were adaptive thinking being on by default and the removal of manual extended thinking.